**Chemical liabilities in a de novo binder sequence**

The developability reference of Anthropic's Binder Gauntlet skill (anthropics/life-sciences repository) finds chemical liabilities by pattern-matching the sequence and then keeping the exposed hits. Exposure is measured as relative SASA (solvent-accessible surface area).

Asparagine deamidation is flagged at N-G, N-S, N-T, N-N and N-H, ranked NG ≫ NS > NT/NN, and it proceeds fastest in flexible, exposed loops. Aspartate isomerisation, which forms iso-Asp, is flagged at D-G (highest), D-S, D-T and D-D under the same exposure logic, although the skill's bundled script counts only the two commonest, D-G and D-S. D-P is an acid-labile bond that cleaves at low pH.

Oxidation concerns M and W, and also exposed H and C, when side-chain relative SASA exceeds about 20%; a buried Met is low risk. The N-glycosylation sequon N-X-[S/T], with X ≠ P, matters only if the protein is ever expressed in a eukaryotic host, but it is still reported.

Free cysteine, seen as an odd Cys count or an unpaired Cys in the model, points to scrambling and dimerisation. Q or E at position 1 can form pyro-Glu. The N-terminal Met is retained unless residue 2 is small (G, A, S, C, T, P, V), which affects the actual N-terminus of an E. coli product. Four or more consecutive identical or same-charge residues, or SEG-style low complexity, are expression and non-specific binding flags.

Every hit gets four annotations: position, relative SASA from freesasa on the monomer model, DSSP secondary structure, and interface membership (any heavy atom within 4–5 Å of the target in the complex model). The context matters because an NG in a buried helix core and an NG in an exposed interface loop are different risks.